**Is there something ready-made for getting a recap of a Slack channel?**

Yes. The partner-built Slack plugin in Anthropic's GitHub repository anthropics/knowledge-work-plugins includes a command named `summarize-channel`. It is defined in the file `partner-built/slack/commands/summarize-channel.md`, whose front matter states its purpose:

```
---
description: Summarize recent activity in a Slack channel
---
```

The command takes one piece of input, a channel name, which arrives as `$ARGUMENTS`, the placeholder for the argument supplied with the command. Its instructions strip any leading `#` from that name, so you can give the channel name with or without the hash sign. The rest of the file is a numbered list of steps for finding the channel, reading it and writing the summary.